A shopper filtering on size = king gets matches in Claude Commerce Agents because search covers option values as well as attributes. The results are normally families, the parent records that carry options; a specific variant may come back only when the backend has already resolved all options from the query. If a platform lets a parent and a child have equal ids, the backend needs to prefix the family's id. The reason, in Anthropic's anthropics/commerce-agents repository, is the single namespace shared by family and variant ids, with no separate variant-id field.